A network administrator, Tobias, hears that developers on his team run a tool that keeps a background process alive on their laptops. He asks which port he should block at the firewall.

There is no port to block. The process is `mcpdod`, the daemon behind the MCP Inspector's mcpdo tool (v2), which holds MCP connections open between commands. It has no TCP port, so nothing off the machine can reach it. The local endpoint depends on the platform:

- **macOS and Linux:** a Unix socket, `mcpdod.sock`, inside the daemon directory, which defaults to `~/.mcp-inspector`.
- **Windows:** a named pipe, `\\.\pipe\mcp-conn-<hash>`, derived from the daemon directory.

The Windows case differs in one respect that Tobias should note. No directory permissions surround the named pipe, so the bearer token that every request must carry is the guard there.